Once a renovation finishes, an office manager needs the old floor plan removed from the desk-booking system and the new one uploaded. Her developer looks for a delete permission for floor plans and cannot find one. For Zoom Workspaces floor maps, the granular-scopes reference in the Zoom plugin, part of Anthropic's knowledge-work-plugins repository, puts both changes under one write OAuth scope. "Add or Update a Workspace floor map" and "Delete Workspace floor map" each use `workspace:write:location` or `workspace:write:location:admin`. Viewing is separate: "Get a workspace location floor map" uses `workspace:read:location` or `workspace:read:location:admin`. The resource name in these scopes is `location`, which is why searching for a floor-map word in the scope strings turns up nothing.